Claude Mythos Preview and models from Claude 4.6 onward share a web search capability on Claude Platform: they can write and run code that keeps only the relevant parts of search results, ahead of the context window. If you are choosing a model for that behavior, choose from this group. The capability is named dynamic filtering and belongs to web search tool versions `web_search_20260209` and later.